Administrative rights over both the repositories and the infrastructure of the Model Context Protocol (MCP) project belong to one role on the Contributor Ladder. Time served in other roles does not lead to it, because eligibility is limited to the project's founders and the people who succeed them. This founding role is the Lead Maintainer.